# Decision guide: using Claude Code away from your desk

Ask where Claude should run, then pick the matching Claude Code feature.

**Should the work continue in the cloud after you go offline?** Use Claude Code on the web. You open claude.ai/code in a browser and start a cloud session, which is Anthropic-managed by default and carries on once you disconnect. This option fits long tasks that need little steering.

**Is a session already in progress on your own computer?** Use Remote Control, which lets a phone or browser drive that session while Claude stays on your machine in the CLI, Desktop or VS Code. Set it up with this command:

```
claude remote-control
```

The `/remote-control` command is the other way to enable it. You then steer from claude.ai/code or the Claude mobile app.

**Does the code live on another machine, such as a dev box or a cloud VM?** Use an SSH session. In the Claude desktop app, add an SSH connection, start a session from the **Code** tab and pick the remote machine. Claude Code then runs on that machine, which must be one that you can log in to with `ssh`. Running the CLI directly on the remote machine is the alternative.

**Do you only have a phone with you?** The Claude app for iOS and Android starts and monitors Claude Code tasks while you are away from your computer. It reaches cloud sessions, and it reaches local sessions through Remote Control.

The same two clients, claude.ai/code and the mobile app, therefore serve both cloud sessions and Remote Control. What changes is whether Claude is working in the cloud or on your machine.